The **Verify** button in Anthropic's Verification Portal checks the link for the cloud account that you entered, whether it is an AWS account, a Google Cloud project, or an Azure subscription. Verification looks for exactly the setup that the portal showed when you granted access in your cloud. When the portal says that the account is linked, follow any further prompts, then click **Done**, which opens the account's page.